# Worked example: a refused marketplace add in Claude Code

A developer's Claude Code user settings declare a plugin marketplace (a catalog of installable plugins) under `extraKnownMarketplaces`. The entry's `source` object is:

```json
{ "source": "github", "repo": "acme-corp/claude-plugins", "ref": "v1.2.0" }
```

In a session, the developer adds the same repository using its `https://github.com/` URL and gets:

`Cannot add marketplace "<name>": its source doesn't match its extraKnownMarketplaces entry in user or managed settings`

**What happened.** The `name` in the fetched `marketplace.json` already has an `extraKnownMarketplaces` entry, and the source the developer gave differs from the listed one. Claude Code refused the add and registered nothing.

**Why the same repository doesn't match.** Two sources match only when their type is the same and every field has the same value. This attempt fails on both counts. Claude Code records an `https://github.com/` URL as a `git` source, while the entry is a `github` source. The entry also sets a `ref` that the developer didn't pass.

**Step 1: check the list.** Claude Code registers marketplaces declared in settings on its own, so the add may be unnecessary:

```text
/plugin marketplace list
```

If the name appears, the marketplace is registered and the developer is done.

**Step 2: add it as declared.** If the name is absent, the developer types the source the way the entry writes it:

```text
/plugin marketplace add acme-corp/claude-plugins#v1.2.0
```

**On older versions.** Before v2.1.287, this refusal read `Cannot add marketplace "<name>": its network source differs from the one declared for it in settings (kind, target, or a fetch-shaping field such as headers / ref / path / sparsePaths)`.